A dropped stream and a restarted process are two situations that one common Claude Managed Agents client pattern in Python leaves unhandled, and either a tool error or a failed send brings that pattern to a halt. The pattern is the simple custom tool streaming loop: one `with client.beta.sessions.events.stream(session.id) as stream:` block that reads `agent.custom_tool_use` events and picks an action from `evaluated_permission`, with no reconnect or retry logic around it.